**The consequential-action gate in the `worker-classification` skill**

Anthropic's claude-for-legal GitHub repository includes an employment-legal plugin, and one of its skills, `worker-classification`, tests whether a proposed engagement should be structured as an employee, an independent contractor (IC), a temp through a staffing agency, or a vendor. Most of the skill is analysis. Its final recommendation is handled differently, because someone may act on it, and the skill places a checkpoint called a consequential-action gate in front of it.

Before Claude produces a final "Proceed as IC / employee / agency / vendor" recommendation, the skill directs it to open `~/.claude/plugins/config/claude-for-legal/employment-legal/CLAUDE.md`, read what is recorded under `## Who's using this`, and check whether the user's Role is Non-lawyer.

A Non-lawyer role triggers a warning and a question. The warning explains the stakes in the skill's own words: "misclassification exposes the company to back wages, taxes, benefits, penalties, and private-action risk, and in several states is strict-liability." The question is whether the user has reviewed the classification call with an attorney. Without an explicit yes, Claude is told not to produce a final "IC viable" or "use this classification" output. It may still produce an analysis marked DRAFT for an attorney to review.

The gate fits a wider limit that the skill states about itself. It says it is not a substitute for outside counsel on close calls, and it names three situations that should always get a human review before the engagement starts: strict-test jurisdictions, contested prongs (elements of a legal test whose application is disputed), and prior-audit situations.